**Q: If I mistype the domain for my Claude Enterprise MCP tunnel, setup will catch it and fail, won't it?**

Don't rely on that. The tunnel stack's setup component has no way to detect a wrong domain, so a person has to check it.

Ask an Owner of your organization (Owner or Primary Owner) to open the tunnel's page in claude.ai and compare both the tunnel ID and the domain with your configuration. For a Helm deployment, the values are in `values.yaml`, as `tunnel.id` and `tunnel.domain`. For Docker Compose, they are in `.env`. The ID starts with `tnl_`, and the domain looks like `abc123.tunnel.anthropic.com`.